At an architecture firm, Leila wants the tooling team's Claude Code settings to outrank those of the other teams. Her first idea is to send just that one team's ID and hope it jumps to the top of the list.

The Claude API endpoint `POST /v1/organizations/claude_code/managed_settings/configuration` expects the full list instead. Its optional `rbac_group_order` parameter is an array of strings naming every RBAC Group that has settings, each listed once, highest precedence first. It must travel with `rbac_group_order_version`, the version from the read the change is based on; each of the two parameters requires the other. Leila's body, with placeholders:

```json
{
  "rbac_group_order": ["<tooling group ID>", "<design group ID>", "<finance group ID>"],
  "rbac_group_order_version": "<version from the read>"
}
```

The Claude Code Managed Settings API is in beta for Claude Enterprise organizations only, and requests need the header `anthropic-beta: ce-claude-code-managed-settings-2026-10-06`.